**Q: Who wrote "How an Anthropic sales leader uses Claude Cowork to run a 4,000-account book", and what does that book of accounts cover?**

Travis Bryant, Head of US Mid-Market GTM (go-to-market) at Anthropic, wrote the claude.com article. He is responsible for 4,000 accounts, split into two groups. Mid-market tech covers technology companies that aren't startups anymore but aren't large enterprises yet either. Industries covers everything else, from financial services and healthcare to retail and manufacturing. In the article Bryant explains how he uses Claude Cowork to prepare customer briefs, pull weekly forecasts and score all 4,000 accounts overnight.